A freelance curriculum writer has drafted guidance on adapting lessons for students at different proficiency levels. He would like to offer it to Anthropic's k12-teacher-skills project on GitHub, but he also plans to reuse the same text in workshops he runs. Will signing Anthropic's paperwork stop him from doing that?

The k12-teacher-skills Individual Contributor License Agreement (CLA), version 2.2, addresses this in its opening paragraph. It states that the agreement "does not change your rights to use your own Contributions for any other purpose." A Contribution is original work that a person intentionally submits to Anthropic for one of its products, so the writer's guidance stays available for his workshops after he submits it. The same paragraph says whom the CLA serves: it is for the protection of the Contributor as well as the protection of Anthropic and its users.